**Q: Since Schwab offers a connector for Claude, doesn't that mean Schwab endorses or oversees the AI tool on the other end?**

No. The listing for the Schwab Advisor Services connector states that third-party providers and AI tools are independent from Schwab and "are not operated, supervised, endorsed, or recommended by Schwab." Schwab describes its connector as a connection layer that lets authorized users retrieve authorized Schwab data for transmission to approved third-party tools and AI services, and it says the connector is not itself an AI model. For additional disclosures, terms and information, Schwab points advisors to SchwabAdvisorCenter.com.